An operations engineer at a publishing house has a script that stops and pages the on-call person whenever it sees a 404 reading only `Not found`, on the assumption that the key has gone missing. It fires on one family of calls even though the same key works on every other call.

Those calls go to the transparency log endpoints of Anthropic's Compliance API. On most endpoints, a bare `Not found` (type `not_found_error`) signals an unauthenticated request or a path that does not exist. On the transparency log endpoints there is a further possibility: with a valid key, the response can mean that there is no log this key can read.

After confirming that the key is in `x-api-key` and starts with `sk-ant-api01-` or `sk-ant-admin01-`, the engineer should consult the errors listed in the transparency log guide.